Next to `hour: int` in her room-search tool, Grace left a code comment about the 24-hour clock, yet the tool definition Claude reads still shows a bare integer. She wants the explanation attached to that one value.

In the MCP Python SDK, an input is described by wrapping its type in `Annotated` and adding a `Field`, from the Pydantic library, with a description:

```python
from typing import Annotated
from pydantic import Field

@mcp.tool()
async def find_available_rooms(
    day: date,
    hour: Annotated[
        int, Field(description="Start hour on a 24-hour clock (2 p.m. is 14).")
    ],
    people: int = 1,
) -> dict[str, Any]:
    ...
```

The type stays `int`, and Claude sees the description next to it in the tool definition:

```json
"hour": {
  "description": "Start hour on a 24-hour clock (2 p.m. is 14).",
  "type": "integer"
}
```

Grace can describe `day` and `people` the same way.